After a Claude Managed Agents (beta) session runs, you may want to check which files the agent wrote to `/mnt/session/outputs`, or how the session changed the memories in a memory store. You may also need the container path of a mounted file, repository or store, or the skills attached to the agents. The Claude Console's session viewer collects these in its Inspector side panel, under the Resources tab.